**Best-effort delivery of MCP notifications**

Best effort is the delivery standard for Model Context Protocol (MCP) notifications, the messages a server sends to tell clients about changes. There is no guarantee that every notification will be sent or received, particularly across transport reconnects. For that reason MCP clients should also rely on polling, which means requesting current data such as `tools/list` themselves, to keep their results fresh.